**Q: Gathering outputs from parallel Claude tool calls in Python. Do I declare the results list once at the top of the script?**

Create it inside the `while` loop, so that each pass begins with an empty list and collects only the results for the current response. With the Anthropic Python SDK:

```python
while response.stop_reason == "tool_use":
    tool_results = []
    for block in response.content:
        if block.type == "tool_use":
            result = run_tool(block.name, block.input)
            tool_results.append(
                {
                    "type": "tool_result",
                    "tool_use_id": block.id,
                    "content": json.dumps(result),
                }
            )
    # append both messages, then call client.messages.create again
```

The `if` skips anything that isn't a tool request, such as text blocks. `run_tool` is your function that executes a tool by name and returns a dict, and `json.dumps` (from `import json`) turns that dict into a string. Afterwards, the list is sent as `{"role": "user", "content": tool_results}`.